**Q: Incident handling through Claude with Better Stack: which tools?**

The Better Stack plugin for Claude, listed in the Claude plugin marketplace, includes these four incident tools:

- `acknowledge_incident`
- `create_incident`
- `create_incident_comment`
- `available_incident_escalation_policies`

Going by their names, the first three acknowledge an incident, open a new one and add a comment to one, and the fourth concerns the escalation policies available for incidents. They correspond to the listing's statement that an agent connected to your Better Stack Uptime and Telemetry data can respond to incidents in natural language.